**A setting that hasn't applied after a day**

A desktop support engineer pushed changed settings and expected every Claude Desktop to restart within 24 hours. At hour 28, a video editor's Mac, busy with a large upload, still runs the old configuration.

The delay fits a change in Claude Desktop v20.12914.0 (2026-12-31) for third-party (3P) deployments. The restart that follows `relaunchEnforcementHours` (24 if unset) began to wait up to 6 hours for uploads, imports, and Terminal commands. It waits up to 6 more hours while a Mac's keychain is locked. Time asleep doesn't count. Changed settings can apply that much later.

If the engineer doesn't want the restart held up, setting `relaunchEnforcementHours` to `0` makes it not wait for uploads, imports, Terminal commands, or a locked keychain.